**If nobody sets `remoteFileDownloads` in Claude Desktop, what's the default for pulling files down from an SSH host or WSL?**

That depends on whether the device is managed. On a device with a Claude Desktop profile or policy, an unset `remoteFileDownloads` means `limited` for file downloads from an SSH host or Windows Subsystem for Linux (WSL). This holds even when the profile leaves the local configuration in place.

In Claude Desktop 6.6395.0 or later, an unset key means `all` on a device where the app finds no profile, policy, or other sign of an administrator. On those versions, deploying a first profile to such a device therefore changes the meaning of the unset key from `all` to `limited`.